**The trust model of `claude plugin eval`**

The Claude Code shell command `claude plugin eval` (v2.1.269 or later) scores a plugin against a suite of test cases. To do that, it loads the plugin's skills, hooks and agents and runs the suite on your own machine, as you. Choosing a plugin to evaluate is therefore the same trust decision as loading it with `claude --plugin-dir`, and the rule is to evaluate only plugins you trust.

Two things execute during an eval, and they are treated differently.

The first is the agent under test, the Claude session that receives a case's prompt. It runs as a `claude -p` child process with the plugin loaded, and every run gets a temporary home directory, working directory and Claude Code configuration. This isolation limits what the agent can reach.

The second is the plugin's own code, and the isolation is not a boundary against it. Hooks and real MCP servers run outside the agent's sandbox. On the network they can reach any host, because no network sandbox applies outside shell commands. Shell commands you grant follow the sandbox's network rules, while a `WebFetch(domain:…)` grant goes to that domain directly. On disk, hooks and servers could modify the files that graders, the pass/fail checks on Claude's output, read when scoring a run.

This limits what a score can mean. When someone else wrote any part of the plugin, or when you start its real MCP servers, the scores are advisory. A suite that passes also says nothing about whether the plugin is safe.